Someone who asks Claude in claude.ai or the Claude desktop app for an Excel workbook, a Word document, a PowerPoint presentation, or a PDF doesn't have to write a skill for it. Pre-built skills cover those four formats and activate on their own when the request calls for them. Because skills run in the code sandbox, this depends on **Code execution and file creation** being turned on. These document skills are called Anthropic skills.